**Q: Once I connect 1Password to Claude, it can get into my vault whenever it likes from then on, right? That's what's holding me back.**

No, connecting doesn't give Claude ongoing access. In 1Password for Claude, you approve credential use task by task. An approval covers the task Claude is working on at that moment, and the access ends when that task is complete. Claude never holds standing access to your 1Password vault.

In practice, when Claude needs a login during a browser task, 1Password shows you the requested item and waits for your decision, confirmed with biometrics. The feature is in beta for Pro, Max, Ultra, Team and Enterprise plans, and it works in Claude Desktop on macOS with Claude in Chrome.